**Response bodies and header values in telemetry test failures**

Someone debugging a failed telemetry destination test in the Claude API will not find the destination's response body in the result. Header values, network addresses and TLS details are likewise never included. A TLS problem, for example, is reported with a message like `TLS failure` and no further TLS information. These exclusions apply to the `error` string of the `failure` result returned by Test a Telemetry Destination.